**Claude Tag bundles as PR Steward's credential store**

A Claude Tag bundle holds credentials that PR Steward can use, such as a login for a private package registry. Set up Claude Tag, create a bundle containing the credential, and turn on that bundle for PR Steward. In a self-hosted environment, the bundle is usable only through a self-hosted Agent Proxy. Take care with scope: PR Steward works on pull requests unattended and reads text there that other people write, which could steer how it uses a credential. Limit each one to the hosts and permissions that building and testing your code needs.